The office manager of a physical therapy practice was told that the company had finished its HIPAA setup for Claude and that she could now hand referral paperwork to the agent in the app on her computer. She opens the app and the agent is still off.

One step remains. The feature is Cowork in Claude Desktop. In a Claude Enterprise organization where the HIPAA configuration is applied to Claude Code (local mode) and Cowork (local mode), it is covered under the Business Associate Agreement (BAA) with Anthropic, so members can process protected health information (PHI) with it. It stays off until an Owner turns it on in Organization settings > Cowork, so she should send her request to an Owner. Opening Cowork on the web or in the Claude mobile app is no substitute, because Cowork in the cloud isn't available while the configuration is applied.